Organized community discussions and support on Discord are the purpose of a forum-focused skill from Automations.app. For a forum post, it produces drafts of titles, first messages, useful tags and follow-up questions. The skill is one of 15 instruction-only skills in the Claude marketplace plugin Discord Messages Skills by Automations.app, where it is listed as `discord-forum-post-design`.